An Enterprise admin can change whether an organization's connectors are limited to verified domains, and the Claude Compliance API logs that change in the feed returned by `GET /v1/compliance/activities` as `org_connector_domain_guard_updated`. The same feed also tracks updates to the organization's own Compliance API settings. Those updates carry the activity type `org_compliance_api_settings_updated`.